**Q: We've long handled `error_during_execution` in our Claude Agent SDK app for the case where our prompt-checking hook runs too long. Is that still how the timeout shows up?**

Only on versions before Claude Code v2.1.208, which ended the query with `error_during_execution` when a `UserPromptSubmit` or `UserPromptExpansion` callback timed out. From v2.1.208 on, Claude Code blocks the prompt with a message that names the hook and the timeout, and the session continues. The prompt doesn't go through, but the query no longer ends with that error. `UserPromptSubmit` has a default timeout of 30 seconds, well below the 600 seconds that most events get. If your check needs longer, set a higher `timeout`, in seconds, on its `HookMatcher`.